A parcel-tracking assistant looks up shipments through a function that its developer exposed to Claude. Sometimes the carrier's server times out. The developer's workaround is to catch the exception and send back an empty string, which says nothing about what went wrong.

The Claude API has a field for failures in user-defined tools, the functions that a developer's own code runs when a response contains a `tool_use` block. The outcome goes back to Claude as a `tool_result`. When execution fails, the developer sets `"is_error": true` on that `tool_result` and provides an informative error message, such as "Carrier lookup timed out for this tracking number."

The flag marks the call as failed, and the message explains the cause. Together they give Claude what it needs for the usual next steps: acknowledging the error, then either trying a different approach or asking the customer for clarification.